Each entry of `files` in `files.json`, the index of a Compliance API ZIP archive of an Artifact version's files, describes one file under `files/`. It has `original_path` (the path in the version), `exported_as` (the path in the archive), `sha256` (lowercase hex), `size_bytes` (before compression) and `mime_type`. `exported_as` is the top-level folder, then `files/`, then `original_path`, but a name that could not be saved or opened safely on every operating system is changed. Find files by `exported_as`, not `original_path`.